# Design note: operating a service on the TypeScript Bedrock SDK

**Scope.** This note covers tracing, logging, middleware, retries and deployment for a service that calls Claude on Amazon Bedrock through Anthropic's `@anthropic-ai/bedrock-sdk`.

**Tracing.** Our service already registers a global OpenTelemetry tracer provider. Version 0.35.0 of the SDK (2026-10-14) added native OpenTelemetry support, so once we upgrade, the SDK creates spans with our provider and they are exported alongside our other traces. Outgoing requests also receive trace context headers from the global propagator. We plan to keep this on. An environment that doesn't want it has two switches: the client option `openTelemetry: false`, or the environment variable `ANTHROPIC_OPEN_TELEMETRY=false`.

**Logging.** Version 0.32.0 (2026-06-30) began passing the client's logger to the AWS credential provider chain. We will configure a logger on the client and require at least that release, so that the chain receives it.

**Middleware.** Client middleware support was added in version 0.30.0 (2026-06-05), which our target release postdates.

**Retries.** The client's retry behavior was changed to exponential backoff in version 0.3.0 (2023-10-25). We will review any retry logic of our own with that in mind.

**Configuration and runtime.** Reading the base URL from an environment variable was added in version 0.6.0 (2023-12-06). Version 0.23.0 (2025-07-21) improved edge runtime support, which is relevant if part of the service moves to an edge runtime.

**Decision.** Among these releases, 0.35.0 is the latest, so it sets our minimum version.